**Q: Our members have started submitting their own skills and plugins to the organization library. What shows up in the activity feed as those move through review?**

The Compliance API (`GET /v1/compliance/activities`) logs three library submission types. `org_library_submission_created` appears when a member submits one of their own skills or plugins for publication into the organization library. `org_library_submission_withdrawn` appears when a pending submission is withdrawn before any reviewer has decided on it.

`org_library_submission_resolved` covers several outcomes: the submission was accepted, it was denied, or an accepted submission finished publishing. The type name alone therefore doesn't tell you that a skill or plugin was approved.